An office manager asks Claude Desktop to move last month's invoices into a new folder. Claude tries to use its file tools, yet the folder never appears and no message explains why.

The tools come from a local Model Context Protocol (MCP) server, in his case the Filesystem Server, and this symptom is a tool call failing silently. Three steps apply when Claude attempts a server's tools and they fail:

1. Look through Claude's logs for errors. They are in `~/Library/Logs/Claude` on macOS, `%APPDATA%\Claude\logs` on Windows and `~/.config/Claude/logs` on Linux.
2. Verify that the server builds and runs without errors.
3. Try restarting Claude Desktop.

He works on a Mac, so he begins by opening `~/Library/Logs/Claude`, where `mcp.log` covers connections and the `mcp-server-SERVERNAME.log` files hold each named server's stderr output.